A freelance developer adds a list of preview features to his usual Claude request so it can build a client's PowerPoint deck, and the call fails because one argument is not recognized. The Skills cookbook's CLAUDE.md in anthropics/claude-cookbooks describes this exact problem: the `betas` parameter is not recognized on `client.messages.create()`. Any request that passes `betas=[...]` has to go through the beta namespace, `client.beta.messages.create()`.

```python
# ❌ Wrong
response = client.messages.create(container={...}, betas=[...])

# ✅ Correct
response = client.beta.messages.create(container={...}, betas=[...])
```

The arguments stay the same, and only the method changes. Requests that use Skills, Claude's packages of instructions, code and resources, pass betas along with the `container` parameter, so his deck-building request belongs on the beta method.